Reading last year's tax figures in a household's estate meeting prep, Wei, a wealth advisor, starts wondering whether the client should convert an account or give assets to the children, and whether one reported figure should be recalculated. The estate-and-tax-brief skill in Anthropic's Claude for Financial Advisors plugin leaves those calls to others, because tax advice and tax strategy are out of its scope.

Its prior-year tax look-back is, in the skill's words, "reported context, not a plan." Claude is told never to recommend a conversion, a harvest, a gifting move or a filing position. It is also told never to recompute a figure that the source system reports. In the brief, each look-back figure is attributed to the return or report it came from, with rates shown alongside their tax dollars and income basis.